**Recordkeeping and eDiscovery for Claude Enterprise conversations**

The Claude Compliance API lets security and compliance platforms bring Claude activity into the tools an organization already uses. It is available to Claude Enterprise plans and Claude Platform customers, but the data differs. Claude Enterprise exposes conversation content such as chats, uploaded files, and projects. On Claude Platform, prompts and model responses are not available through the Compliance API. Four integrations deal with keeping or collecting records, including for eDiscovery, the collection of electronic records for legal review.

RelativityOne is built around collection. Legal, compliance, and security teams use it to gather Claude Enterprise prompt and response data (chats, uploaded files, and projects) directly through the Compliance API. It automatically maps, preserves, and processes that data into a reviewable format, including normalization into Relativity Short Message Format (RSMF), and it keeps the metadata and transparency required for defensibility.

Shield is built around storage and surveillance. It captures Claude Enterprise chats, files, projects, and artifacts into compliant long-term storage and watches them with behavioral analytics and risk detection based on natural language processing (NLP). Its audience is regulated financial institutions, which get an examination-ready recordkeeping and eDiscovery layer for their Claude usage.

Smarsh Capture monitors and retains Claude Enterprise interactions over a direct connection to the Compliance API. Customers gain structured access to Claude conversations, consistent and complete records, and support for audit and regulatory response.

Proofpoint pairs retention with protection. Activity is captured and retained for eDiscovery, supervision, and compliance, while data loss prevention (DLP), AI-aware classifiers, and Insider Threat signals protect sensitive data in prompts, responses, and files. These controls are consistent with the ones protecting the rest of the organization's tech stack.